Analyzing a dataset, charting it and working through the math behind it can all happen server-side on the Claude API with no package installation. Claude can draw charts using seaborn or matplotlib, turn to mpmath or sympy for mathematics, and do the data work with statsmodels, scikit-learn, scipy, numpy or pandas. Each of these Python libraries ships in the sandboxed container of the code execution tool.